`--from-file=ca.crt --from-file=ca.key` are the flags that put your new certificate authority (CA) and its key into a Kubernetes Secret for a Helm-installed Claude Enterprise MCP tunnel whose CA you supplied. Run the command from the directory holding both files, choosing a Secret name that isn't already used:

```bash
kubectl -n mcp-tunnel create secret generic <new-name> \
  --from-file=ca.crt --from-file=ca.key
```

Next, note the old name in `certificates.caSecret` and set that value to the new one. Repeat the work in each cluster, and substitute your install's name if it differs from `mcp-tunnel`.